Asking "what's coming up" or mentioning "upcoming events" matches a declared trigger for one of the equity-research skills in Anthropic's GitHub repository anthropics/financial-services. The phrases "earnings calendar", "event calendar", "catalyst tracker" and "catalyst calendar" are listed as triggers too. All six lead to the same place: the `catalyst-calendar` skill, which tracks earnings dates, conferences, product launches, regulatory decisions and macro events for a set of covered companies.